**I'm new to the Zoom Video SDK and my React Native app just won't get into a session. Where do I even start looking?**

Start with the token and the startup order. The React Native troubleshooting guide in the Zoom plugin for Claude (in the repository anthropics/knowledge-work-plugins) lists both as checks for a failed session join.

For the token, validate your JWT (JSON Web Token) on three points: its format, its expiry and its claims, meaning the fields carried inside it. For the startup order, make sure that SDK init and provider setup have completed before your code attempts the join. A third check from the same guide concerns the join config fields and how they are named, since `userName` and `username` can be mismatched between versions.